**Brad Medairy on portfolio review with Claude Mythos**

Brad Medairy, President of National Cybersecurity at Booz Allen, described the scale of a review done with Claude Mythos in Anthropic's October 6, 2026 article: "One analyst reviewed eight production systems across 138 repositories in twelve days. Without Mythos, a portfolio review at that scale would have taken us several months with a larger team." Medairy also cautioned that although Mythos can create a large candidate set quickly, teams still need to validate findings, deduplicate systemic patterns and route issues to the right owners.